**Q: If I self-host Claude Managed Agents, do my outcome sessions automatically get zero data retention?**

Self-hosting is only half of the condition. The exception to the zero data retention (ZDR) ineligibility of Managed Agents reads "self-hosted Managed Agents under Legacy ZDR," so the deployment has to be self-hosted and it has to be under Legacy ZDR. No other exception exists.

In every other case, an outcome-oriented session is not eligible for ZDR. That term means a session where you sent a `user.define_outcome` event and the agent iterates until a grader finds that your rubric is met. Outcomes are a beta feature. Sessions are stateful resources, and their transcripts persist until you delete them.